**`Anthropic::BetaRefusalFallbackMiddleware` and output already streamed**

`Anthropic::BetaRefusalFallbackMiddleware` is the Ruby name for the beta client-side middleware that retries refused Claude requests on the fallback models you list. When it retries a streamed refusal, the fallback model continues the partial output, provided the refusal allows that. The Claude API may reject a retry in this continuation form, and the middleware then sends the retry once without it. The Python, TypeScript, C#, Go, Java, and PHP versions follow the same rule.